On Salesforce, the `crm-autopilot` skill in Anthropic's small-business plugin runs its deal cleanup checks against the `Opportunity` object. It reads the fields through the discover → describe → dispatch_readonly flow described in the skill's `salesforce-fields.md` file. The fields are `LastActivityDate`, `NextStep`, `StageName`, `CloseDate` and `Amount`. A null `LastActivityDate` means nothing was ever logged. `StageName` and `Amount` are flag only and are never written.